The evaluated permission on a `BetaManagedAgentsAgentCustomToolUseEvent` determines what a C# client of Claude Managed Agents (beta) does with a custom tool, meaning a tool that the client's own code executes. `"allow"` is the only value that means run it now. `"ask"` means get approval first. `"deny"` needs no action, since the server answers a denied call. Any other value is a reason to throw without running the tool.

```csharp
string? permission = e.EvaluatedPermission?.Raw();
if (permission == "allow") await Run(call);          // your code: execute and send the result
else if (permission == "ask") await AskFirst(call);  // your code: get approval and confirm
else if (permission != "deny")
    throw new InvalidOperationException($"Not running {call.ID}: its permission is '{permission}'");
```